Claude Cowork, where a user hands Claude a task to complete, keeps working in the background after the user closes the laptop, and since Anthropic's July 7, 2026 update its scheduled tasks run with no device online. Anthropic illustrates this with Monday's client prep set for 6 am: Claude works through the email threads, transcripts and recent news, builds the briefing doc, and leaves the follow-up email drafted but unsent.